`Task` and `Event` are the two Salesforce objects that the `crm-autopilot` skill (Anthropic's small-business plugin) uses to log activity. A call is a `Task` with `Subject`, `Description` (the summary, never the transcript), `ActivityDate` (the real date), `Status` = Completed, `TaskSubtype` = Call, `WhoId` (contact or lead) and `WhatId` (opportunity). An email is a `Task` with the same fields but `TaskSubtype` = Email. A meeting is an `Event` with `Subject`, `Description`, `StartDateTime` and `EndDateTime` (the real times), `WhoId` and `WhatId`.